**Q: My understanding is that Firecrawl in the Claude marketplace only does one-off searches and single-page extraction. Right?**

No, the Firecrawl plugin's Claude marketplace listing describes more than that. Beyond web search and content extraction, the listing says Firecrawl also supports browser interactions, multi-page crawls, structured research jobs, website change monitoring, and account credit-usage checks. Multi-page crawls mean it is not limited to one page at a time, and website change monitoring concerns how a site changes rather than a single snapshot. The last item, credit-usage checks, is about the account itself rather than web content. Those five capabilities are Firecrawl's claims as stated in its listing.